Every Monday, an account executive reviews which prospects came in and what was said to them. Her company is considering AI agents that speak with buyers, and she asks whether the related plugin has any tools that deal with prospects, conversations and record fields.

Spara's plugin in the Claude Marketplace includes six such tools among its 21. For leads, it has `get_lead` and `list_leads`. For conversations, it has `get_conversations` and `list_conversations`. For data fields, it has `list_crm_fields` and `list_data_model_fields`, where CRM means customer relationship management. Leads and conversations are central to the product, since Spara says its agents talk directly to buyers, qualify every website visitor and reactivate dormant leads. The names appear under Tools at claude.com/marketplace/plugins/spara.